**The `plugins` option of `test` in `claude-code/testing`**

`plugins` is an array in the options object that you pass to `test`, between the test's name and its body, in a TypeScript test for a Claude Code mod. Each entry is a mod written inline: an object with a `name` and a `register` function that attaches its hooks. These mods load along with the mod under test when you run `claude plugin test`.

```typescript
const reader = {
  name: 'reader',
  register(on) {
    on('tool.call', async ($, e, next) => {
      return { result: 'reader answered' }
    })
  },
}

test('admits a mod that starts no process', { plugins: [reader] }, async ($, on) => {
  // test body
})
```